Ibrahim is writing an onboarding script for new laptops at his agency. One step should turn on verbose output in Claude Code, and he has been planning to leave a note asking each new hire to change it by hand.

He can script it. In `-p` mode, the non-interactive way to run Claude Code, the `/config` command changes a setting when it is given a `key=value` argument. For verbose output, the key is `verbose` and the value is `true`:

```bash
claude -p "/config verbose=true"
```

The setting name and its value are joined by an equals sign and follow `/config` in the prompt. Command support in `-p` mode differs from the terminal interface, and this argument form is how `/config` changes a setting there.